**Defenses built on what the plaintiff knew or left undone**

Actual knowledge of a risk, voluntary acceptance of it, and an injury resulting from it are the baseline showings for assumption of risk. A second defense turns on avoidable loss: reasonable effort could have reduced the plaintiff's damages, that effort was not made, and the possible reduction has an amount that must be shown. This one is failure to mitigate damages. Anthropic's claude-for-legal repository lists both in the element templates of the claim-chart skill, which are baselines and not authority.